The bedrock-mantle endpoint is one of two web addresses through which code reaches Claude in Amazon Bedrock. Getting a first reply through it with Python has three prerequisites: an AWS account, Python 3.10 or later, and the AWS CLI. The AWS CLI is the tool for using AWS from a terminal, and it's what you use to sign in before your Python file sends its request.